An MCP host, in the Model Context Protocol (MCP), is the AI application that coordinates and manages one or multiple MCP clients. Those clients are the components that hold connections to MCP servers and obtain context from them for the host to use. Claude Code, Claude Desktop and Visual Studio Code are examples of applications that act as MCP hosts.